**The scheduled polling worker for the Claude for Government Compliance API**

A scheduled polling worker is the small job most deployments use to connect the Claude for Government Compliance API to a SIEM. It calls the API on a fixed interval, sends each event to the SIEM's HTTP ingest endpoint, and saves a time watermark, a timestamp telling the next run where to resume. The API serves only the most recent 30 days of activity, so a worker that falls more than 30 days behind has no way to recover the gap.